**Update Compliance Settings on Claude Platform on AWS**

On Claude Platform on AWS, Update Compliance Settings is reached at the regional host `aws-external-anthropic.$AWS_REGION.api.aws`. The curl request below is signed with SigV4 through `--aws-sigv4`, passes AWS credentials and a session token, names the workspace in the `anthropic-workspace-id` header, and enables the Compliance API by setting `state` to `enabled`.

```bash
curl https://aws-external-anthropic.$AWS_REGION.api.aws/v1/organizations/compliance_settings \
    -H 'Content-Type: application/json' \
    -H 'anthropic-version: 2026-10-21' \
    --aws-sigv4 "aws:amz:$AWS_REGION:aws-external-anthropic" \
    --user "$AWS_ACCESS_KEY_ID:$AWS_SECRET_ACCESS_KEY" \
    -H "x-amz-security-token: $AWS_SESSION_TOKEN" \
    -H "anthropic-workspace-id: $ANTHROPIC_AWS_WORKSPACE_ID" \
    -d '{
          "state": {
            "type": "enabled"
          }
        }'
```